An operations engineer is writing a shell script to watch a Claude Managed Agents session that triages server alerts. He pastes a stream URL containing square brackets into the terminal, and the shell complains about a pattern before any request is sent.

The brackets belong to `event_deltas[]`, the query parameter that turns on event deltas (beta), which are live previews of the agent's response. In a shell, `[]` is a glob pattern, so the URL should be quoted whenever the request is built there. Percent-encoding the brackets as `%5B%5D` works too.

```bash
# Quoted, with literal brackets
STREAM_PATH="/v1/sessions/$SESSION_ID/events/stream?event_deltas[]=agent.message"

# Percent-encoded brackets
STREAM_PATH="/v1/sessions/$SESSION_ID/events/stream?event_deltas%5B%5D=agent.message"
```

Both forms request the same previews. He also keeps quotes around the variable, as in `"$STREAM_PATH"`, when passing it to his HTTP command.